**I was told background summarization can never be compatible with preserved thinking on the Claude API. Still true?**

That holds only without the `compact-2026-09-04` beta, which provides on-demand compaction. Preserved thinking, on models such as Claude Fable 5.2 and Claude Haiku 5.5, requires that the history before a `thinking` block stay as it was sent. Background compaction (a second request writes a summary that is later swapped in) and keep-tail compaction normally violate that, with no append-only client-side form available. With the beta, both become append-only with respect to preserved thinking, so they stop being edits to earlier history.